**Message Batches and turns that span more than one batch**

The Message Batches API supports Resumable Messages, a beta feature (header `resumption-2026-10-08`) for continuing a Claude turn that stopped before it was finished. A pause happens at the level of one request that has the feature enabled, and the batch as a whole doesn't pause. To carry on, the developer checks the results when the batch ends, sends the resumption token back in a new batch, and repeats those two steps until the turn ends.